**"Require SSO for Claude" and "Require SSO for Console"**

**Require SSO for Claude** and **Require SSO for Console** are settings that an admin turns on for each domain, as needed, in Claude centralized management. They carry a risk: a domain that requires single sign-on but has no identity provider (SSO application) blocks its users from signing in. Turning them on is one of the steps in setting up multiple identity providers, a beta feature for parent organizations enrolled in centralized management on Enterprise plans and Claude Platform.